Whether an agent should keep working after losing one Model Context Protocol (MCP) server is up to the developer in Claude Managed Agents (beta). An agent that depends on a GitHub MCP server might be held back from further interaction, or have its credential rotated after the server rejects it. An agent that can manage without that server's tools can simply carry on. The signal that prompts this choice is the `session.error` event emitted for the failing server.